**How to prepare a Claude Team plan rollout as an administrator**

The Claude Team plan puts access and billing management in one centralized place, and these admin tools come with Standard seats as well as Premium. The following steps cover the decisions to make before inviting people.

1. **Count the seats.** The plan starts at two members and tops out at 150 seats. If a Team organization needs seat 151, the route is migration from Team to the Enterprise plan.

2. **Plan sign-in.** Team offers Single Sign-On (SSO) and Domain Capture, which strengthen authentication security and improve the user experience. Just-in-Time (JIT) provisioning streamlines user authentication and helps manage access across the organization.

3. **Assign roles.** Role-based permissioning lets you customize access levels and control which privileges each user holds.

4. **Decide what happens at the limit.** Each seat includes a set amount of usage. To let people continue past it, the organization enables usage credits and prepays for them. Members on all seat types can then go on using Claude, Cowork and Claude Code after reaching their included limits.

5. **Set spending caps.** Spend controls let you cap spending for the organization as a whole. Caps for individual users can also be set, but only where that option is available.

6. **Tell members about enterprise search.** This dedicated search project for unified knowledge access needs no member-by-member handout, since it is provisioned automatically for everyone in the organization. Its optimized search instructions are already configured, and it searches Slack, Microsoft 365 and custom connectors.